`claude --version` is the check that a Claude Code install on Windows succeeded. Open a new terminal after the installer finishes and run the command there. A working install prints a version number, for example:

```text
2.1.211 (Claude Code)
```

The check is the same whichever installer was used, whether the PowerShell command (`irm https://claude.ai/install.ps1 | iex`) or the CMD command that downloads and runs `install.cmd`.